**Q: I assume Parcha was already working with Claude before it picked up the Agent SDK, and this wasn't its first Anthropic product. Correct?**

Correct. Anthropic's customer case study says Parcha, which builds compliance tools for banks and fintechs, selected the Claude Agent SDK after two years of building with Claude models. The decision rested on proven results and on deep familiarity with the technology's capabilities. The case study also gives the reasons the team chose Claude specifically: its extended reasoning capabilities and its reliability. Both are described as critical factors for compliance applications, where errors have regulatory consequences. No particular Claude model version is named in the case study.